**Q: Our developers all have AWS CLI profiles, so we set up Claude Desktop on 3P to use one for Claude Platform on AWS. Now Code sessions in WSL won't open. What did we misconfigure?**

The authentication method itself is the obstacle. When Claude Desktop uses an AWS profile (the **Cloud vendor profile** credential kind), it refuses Code sessions in Windows Subsystem for Linux (WSL).

Switch to an API key or a helper script. An API key is stored in the configuration and shared by everyone. A helper script sits on each device and prints the key, which suits cases where a key can't be stored in the configuration. Generate the key in the AWS Console under **Claude Platform on AWS > API keys**, since Claude Console keys don't work with this provider.